The `compaction` block in the response content is the signal that catches every pause from `pause_after_compaction`, an option of beta threshold compaction (`compact_20260112`) in the Claude Messages API. The stop reason is less dependable for this job. Code that tests only `stop_reason == "compaction"` misses the case where safeguards block the summary, because the stop reason is then `refusal`.